**Keeping track of prompt revisions**

Tomasz writes a bot that sorts maintenance requests for a property company. He keeps files named `prompt_old`, `prompt_new` and `prompt_final2`, and he has lost track of which one is live.

Claude Managed Agents numbers prompt revisions for him. With the Python SDK, creating an agent returns `version: 1` automatically, with no request for a version:

```python
from anthropic import Anthropic

client = Anthropic()
agent = client.beta.agents.create(
    name="maintenance-triage",
    model="claude-sonnet-5-5",
    system="Classify each maintenance request by team and priority.",
)
print(agent.id, agent.version)  # version is 1
```

Every later `client.beta.agents.update` call produces a new version under the same agent `id`. Versions are immutable, so version 1 stays exactly as written after version 2 exists. The version number is what Tomasz later passes to pin a session to one prompt or to roll back.